**Clocks change next month. Will my evening report from a Claude scheduled deployment drift by an hour? In my experience schedulers convert everything to a fixed offset when you save.**

It won't drift. Scheduled deployments in Claude Managed Agents (beta) match the cron expression literally against the wall clock of the configured timezone. Take `"0 20 * * *"` with `America/New_York`: it fires when New York clocks read 8:00 PM, under EST in winter and under EDT in summer, and you don't edit the expression when the clocks change.

The exception to watch is the early-morning transition itself. A local time skipped on spring-forward day isn't triggered, and one repeated on fall-back day fires twice. An 8:00 PM schedule sits well outside that 1–3 AM window.